A learning coordinator at a logistics company has been asked to suggest training for two groups. The first is a set of developers who want hands-on technical practice. The second is a handful of directors who say that AI has altered how they set plans and reach decisions. She needs to know which group a particular set of online talks was designed for.

The Guest Lecture Series: Leadership in Engineering, a webinar series on claude.com, fits the directors. It is built for engineering leaders whose roles are changing with AI, and it describes that change as running "from how they plan roadmaps to how they make decisions." For the developers, claude.com lists a different offering, "Build faster with Claude on Google Cloud," a technical webinar series from Anthropic and Google Cloud. She sends the leadership series to the directors because its intended audience matches their situation.